"You belong in the loop" is a key takeaway of the lesson "Tying it all together" in Claude Academy's AI Fluency for K-12 Educators course. It means that the educator remains part of any task done with AI. The course pairs it with a second statement: the work isn't "done" when the AI finishes. The educator still evaluates what comes back and takes full ownership of the final output.